`model`, `system` and `skills` cannot be changed on a session that already exists in Claude Managed Agents (beta). Of the agent-configuration fields, just `tools` and `mcp_servers` remain editable after creation. A session that needs values for the other three that differ from its agent's must set them up front with `agent_with_overrides`, as in this Python call:

```python
session = client.beta.sessions.create(
    agent={
        "type": "agent_with_overrides",
        "id": agent.id,
        "system": None,
        "skills": [],
    },
    environment_id=environment_id,
)
```

This session starts with its system prompt and skills cleared.